One good signature suffices for a checkpoint already in your storage, provided its key was signing at the time you saved it. A checkpoint just fetched from Anthropic's beta Access Transparency log faces a stricter test: all required keys must have signed it validly. Matching a key to its signature uses a 4-byte prefix. Among the lines named for your log's origin, decode each and pick the one that starts with the key's `key_hash`; the bytes after that prefix are checked with the matching `public_key`. These rules form the checkpoint signature step of a verification run.